The manifest for Claude for Microsoft 365 is a small XML file that tells Office where to load the add-in from. In Claude for Government, where this Office add-in is in early access, the agency's Claude for Government host is written into the manifest. Office loads the add-in from that host, and the add-in sends both its sign-in traffic and its chat traffic to the same host.